**SSE MCP servers in Claude Code plugins**

An SSE (Server-Sent Events) server is a hosted Model Context Protocol (MCP) server that a Claude Code plugin reaches over HTTP, with server-sent events used for streaming. The basic entry in the plugin-dev mcp-integration reference has a `type` and a `url`:

```json
{
  "hosted-service": {
    "type": "sse",
    "url": "https://mcp.example.com/sse"
  }
}
```

An optional `headers` object adds custom headers, such as `"X-Client-ID": "${CLIENT_ID}"`, or `"Authorization": "Bearer ${API_TOKEN}"` for token authentication.